**Worked example: three jobs done with Claude Connectors**

Connectors are the name that Claude gives to MCP Servers that users can connect to instantly. An MCP Server is how an application makes its tools and data available under the Model Context Protocol (MCP), and Connectors offer a straightforward route for linking Claude to work apps. Consider a small product team with three jobs to do.

*Job one: update the tickets.* The team's planning notes are in Notion pages, and its tickets are in Linear. With the Notion and Linear Connectors, Claude can access the Notion pages and use them to update the Linear tickets. Unstructured context in one system becomes organized tickets in a separate project management system.

*Job two: build a prototype.* A designer has drawn an interface in Figma. The Figma Connector lets Claude access designs within Figma, which allows Claude Code to create a working prototype of a website, application or user interface based on that design.

*Job three: produce a new design.* Through the Canva Connector, Claude connects to the tools that Canva provides and generates new designs directly within Canva.

These jobs illustrate a claim that Anthropic makes about MCP in general: the protocol lets large language models go beyond chat and perform real-world tasks. Anthropic's own examples of such tasks are reading an email thread and sending a reply, accessing a codebase and deploying an update, and reviewing a design brief and generating a first draft.